`Next()`, `Current()` and `Err()` are the three methods on the value that `client.Beta.Organization.Users.ListAutoPaging` returns in the Go SDK. Together they auto-page the member list of the Claude Admin API, which manages an Anthropic organization. `Next()` drives the loop, `Current()` gives the member at the present position, and `Err()` is checked for errors once the loop has ended. The Admin API is in Go SDK releases from August 26, 2026 on.

```go
users := client.Beta.Organization.Users.ListAutoPaging(ctx, anthropic.BetaOrganizationUserListParams{Limit: anthropic.Int(10)})
for users.Next() {
	user := users.Current() // ...
}
if err := users.Err(); err != nil { /* handle */ }
```